**Trying out a prompt you just wrote**

The order of steps matters when you want to run a saved message that you have only now put on your MCP server. Picking the prompt from the command list that `/` opens in Claude Code, and following it with a value like `2027-03-01`, comes second. The first step after adding any prompt to the server is to begin a new Claude Code session.